**Q: I thought `Read(.env)` in a Claude Code deny list only caught the top-level file, so I've been adding `Read(**/.env)` too. Do I need both?**

One is enough. Bare filenames follow gitignore semantics in Claude Code's `Read` and `Edit` rules and match at any depth, which makes `Read(.env)` and `Read(**/.env)` equivalent. Either deny rule blocks any `.env` at or under a directory that the rule anchors at, such as the current directory. On Claude Code v2.1.325 or later, the anchors also include each additional directory.

Neither rule blocks a `.env` elsewhere, for example in another project or above every directory the rule anchors at. To cover the whole machine, use `Read(//**/.env)`, which anchors at the filesystem root and blocks any `.env` anywhere on the filesystem.